**Q: So close, yet so far! Claude's computer use clicks get to the right part of my 4K screen, then miss the little icons by a hair. What can I change?**

Near misses with Claude's computer use tool have three usual causes: the target is tiny, shrinking a 4K or larger capture erased the detail, or the resize stretched the image out of proportion.

Start with `zoom`, one of the member tools (individual actions) of the `computer_toolset_20260801` toolset. Leave it enabled and actually implement it in your environment, so Claude can examine the region at full resolution. You can also capture at a lower DPI, or crop the screenshot to the area that matters. Whenever you resize, keep the original aspect ratio so that shapes and positions aren't distorted.